Contract Reasoning (`skills/contracts`) is a skill in Anthropic's Claude for Healthcare plugin, published in the GitHub repository anthropics/healthcare. Intended for payer and provider audiences, it answers questions asked in plain English across a corpus of contract documents and backs the answers with verified citations. The whole plugin is experimental. It is provided as-is for evaluation against test or sandbox systems, it has not been validated for clinical use, and it should not drive patient-care or coverage decisions without qualified human review.